An engineering manager at a robotics company, Ravi, wants his key-maintenance job to record who made each Claude API key and which workspace it belongs to. He has been asking colleagues in chat.

The reply from Update API Key, the beta Claude API endpoint `POST /v1/organizations/api_keys/{api_key_id}`, carries such details. Its example response includes:

```json
"created_by": {"id": "user_01WxYzAbCdEfGhJkMnPqRsTu", "type": "user"},
"key_type": "user",
"principal": {"type": "user_actor", "user_id": "user_01WxYzAbCdEfGhJkMnPqRsTu"},
"scope": {"type": "workspace", "workspace_id": "wrkspc_01AbCdEfGhJkLmNpQrStUvWx"}
```

In this example `created_by` holds an `id` with `"type": "user"`, `principal` holds `"type": "user_actor"` and a `user_id`, and `scope` holds `"type": "workspace"` and a `workspace_id`. The `key_type` is `"user"`. Ravi's job can log these whenever it updates a key, bearing in mind that the values shown come from one example key.